Saved HTTP requests are how the testers at a car-rental company exercise their damage-report summarizer. Each saved request was built for the Claude API and carries an `x-api-key` header, and some also carry `anthropic-workspace-id`. The company now reaches Claude through its Google Cloud project, using Claude Models on Google Cloud (Anthropic managed), and a tester asks which headers to keep.

Both of those headers should be removed. This offering authenticates with an `Authorization: Bearer` header that holds a Google access token, so `x-api-key` should not be sent. The workspace is named in the URL path, so `anthropic-workspace-id` should not be sent either:

```text
https://claude.googleapis.com/v1/projects/{project}/locations/global/workspaces/{workspace}/invoke/v1/messages
```

The `anthropic-version` and `anthropic-beta` headers stay as they were, along with the request body.